**An agent that only reads and comments on issues**

Imagine an agent in Claude Managed Agents (beta) that should list issues, fetch one, add a comment, and do nothing else with a GitHub Model Context Protocol (MCP) server. The default would enable all of the server's tools, so the three wanted ones are enabled by name and the rest are switched off together. The setting that switches them off is `default_config.enabled` with the value `false`:

```json
{
  "type": "mcp_toolset",
  "mcp_server_name": "github",
  "default_config": { "enabled": false },
  "configs": [
    { "name": "get_issue", "enabled": true },
    { "name": "list_issues", "enabled": true },
    { "name": "add_issue_comment", "enabled": true }
  ]
}
```